A failing eval tells a team that its Claude application missed a success criterion in an empirical test, but it does not say which remedy is best. Some criteria respond to changes in the prompt, while others are better handled another way, as when a latency or cost goal is sometimes met more easily by switching models. The criteria that a prompt can control are the focus of Anthropic's prompt engineering guide.